**Verifying `.pii-mask` on sensitive fields**

`.pii-mask` is a CSS class that marks a field to be masked, meaning hidden from the support agent, during a Zoom Cobrowse session. The Zoom plugin's customer support co-browsing guide lists "Agent sees sensitive data" among its common issues, and its solution is to verify that `.pii-mask` has been applied to the sensitive fields. The class is one of the selectors in the guide's masking settings:

```javascript
maskCssSelectors: ".pii-mask, .sensitive, [data-private]"
```